Analyzing how AI affects society and the economy takes data, and Anthropic gathers data for this analysis from the responses people give in automated user research interviews. Those interviews are detailed, are conducted at scale, and are run by a tool powered by Claude on Claude Free, Pro and Max. That tool is Anthropic Interviewer.